**There's a file called `active_config` in my Anthropic config folder and I didn't create it. Where did it come from?**

*All I remember doing is signing in with the `ant` CLI last week, so I'm a bit puzzled.*

Your sign-in most likely wrote it. `<config_dir>/active_config` is a one-line file holding the name of the active profile, the named configuration file that the Claude SDK and the `ant` CLI read. Two commands write it:

- `ant profile activate <name>` writes it.
- `ant auth login` writes it when the login names a profile, or when the file doesn't exist yet.

A first `ant auth login` on a fresh machine matches that last case. To point the file at another profile, run:

```
ant profile activate production
```

`$ANTHROPIC_PROFILE`, when set, still takes priority over the file's contents.